**Q: Is it safe to just loop until Claude stops handing me resumption tokens?**

Add a cap of your own. Resumable Messages, in beta on the Claude API with the `resumption-2026-10-08` header, let a long assistant turn pause and return a token that a later request uses to continue. One turn may pause again and again, so a loop that only checks for a new token can keep sending requests. Decide on a limit for the turn in your client, and quit resuming when you hit it, even if `stop_details.resumption` still has the type `available`. Cost is a good reason to do so: the API bills every request that it serves, including retries.